**To test things I walked leaf indexes upward on the Access Transparency inclusion endpoint until it returned 404. Will that position work if I wait?**

Nothing guarantees it. On `GET /v1/compliance/transparency_log/inclusion` (beta, Compliance API), a `404` says that the latest published checkpoint, the log's signed commitment to its entries so far, does not cover the position you sent. It gives no reason.

What happens next depends on where the number came from. An index read from `transparency_log_leaf_index` on an event the Activity Feed served is only briefly uncovered: a covering checkpoint is published shortly, so retry after a short delay. A number you made up by counting was never served by the feed, and Anthropic makes no promise that any checkpoint will ever cover it. Both cases return the same `404`, so track each index's origin yourself.